**Q: How does morning-plant-pulse locate the plant's profile and rates before it starts?**

Finding the plant setup comes first for this Claude for Manufacturing skill. It tells Claude to run a shared script from the task's own folder, and never to `cd` into the plugin:

```
python3 -I <this skill's folder>/../../shared/scripts/plant_setup.py find
```

Here `<this skill's folder>` stands for the morning-plant-pulse skill's directory. After running the command, Claude is told to do the `setup_page_first` step, then read the plant profile at `profile_path` and any rate at `rates_path`. Those two paths are what the optional `--profile` and `--rates` arguments of the skill's compute engine, `pulse_compute.py`, take.